Claude Models on Google Cloud (Anthropic managed), the service for calling Claude through your own Google Cloud project, can't have discounts applied to past usage. If you have an existing discount, contact your account representative before you start the setup. Either your Anthropic representative or your Google Cloud representative is the right person to reach.